I'm in HR and don't have our termination memos handy today. What happens when the employment-legal plugin's setup asks me to upload them?

You get three options. For uploads such as the handbook, termination memos or a jurisdiction table, the cold-start-interview skill of the employment-legal plugin (anthropics/claude-for-legal) has Claude invite you to paste the contents, share a file path, or say "skip for now." If you skip, the gap is flagged in your configuration so that you can fill it later. Claude is told to actually wait for your reply. The same holds for any question that needs more than a quick tap: Claude is to say "This one needs a typed answer — I'll wait" and not move to the next question until you respond.